ga4-key-events-check is one of the skills in Google Analytics Skills by PaidSync.ai, a Claude marketplace plugin for Google Analytics 4 (GA4). It checks that the key events in GA4 count real results. To do so it looks at which events are set as key events and whether each one fires. It also examines double counting, the counting method in use, and events that fire on page load.